When an Express server on Node.js hosts an embedded Zoom SDK page that needs SharedArrayBuffer, a small middleware can attach the two required headers before passing control onward:

```javascript
app.use((req, res, next) => {
  res.setHeader('Cross-Origin-Opener-Policy', 'same-origin');
  res.setHeader('Cross-Origin-Embedder-Policy', 'require-corp');
  next();
});
```

The pair is known as COOP/COEP. This middleware is the Node.js/Express approach shown in Web SDK Embedding, a guide in the Zoom plugin for Claude.